`betas:` is the Anthropic Ruby SDK parameter that lists the beta features for a Claude API request, as an array of strings such as `"task-budgets-2026-03-13"`. It is valid only on methods under `client.beta`, for example `client.beta.messages.create`. The non-beta path, including `client.messages.create`, is not a valid place for it.

```ruby
response = client.beta.messages.create(
  model: :"claude-opus-5-6",
  max_tokens: 16000,
  output_config: { task_budget: { type: :tokens, total: 64_000 } },
  tools: tools,
  messages: messages,
  betas: ["task-budgets-2026-03-13"]
)
```